**A conversation about two totals that disagree**

Priya and Tom both pull cost data from the Claude Enterprise Analytics API, and this morning their numbers for today differ.

**Priya:** I summed `user_cost_report` across every user, and it's lower than your product-level total. Did I drop a page?

**Tom:** Probably not. Look at my report, which is grouped by `product`. There's a row with `product: null`, meaning cost not tied to a known product. Some spend from the last few hours can land there, and that recent spend has no user yet, so `user_cost_report` and `user_usage_report` skip it.

**Priya:** Permanently?

**Tom:** A later data refresh assigns the product, plus the user if there is one. When you fetch those days again, overwrite what you stored. If you merge, the cost stays in the old `null` row and also shows up in its new row, so you count it twice.

**Priya:** I'm on page three of an ungrouped cost query. Can I add `group_by[]` now and carry on with my cursor?

**Tom:** No. On the cost and usage endpoints, a pagination cursor belongs to the exact query that issued it. Change the grouping, `products[]`, `order_by`, the dates or any filter, and the old cursor gets a 400 error. Begin again at the first page without one.

**Priya:** One more thing. A row says `"41280.000000"`. Did someone spend forty-one thousand dollars?

**Tom:** That string is in cents, so it's $412.80 USD. In Python I convert it like this:

```python
from decimal import Decimal

dollars = Decimal("41280.000000") / 100
```

Stick with a decimal type. Parsing into a binary float is something to avoid for any value that might run past several million dollars.